**The whiteboard `collaborator` path in the Zoom Whiteboard API**

`/whiteboards/{whiteboardId}/collaborator` is the Zoom Whiteboard API path for a whiteboard's collaborators, and the last word is singular. According to the Zoom plugin's Whiteboard reference, `GET` on it returns the collaborators, `PATCH` updates them, and `POST` shares the whiteboard to new users or team chat channels under the operation ID `AddAWhiteboardCollaborator`. Appending a collaborator's ID gives the path used for removal.

```
GET    /whiteboards/{whiteboardId}/collaborator
PATCH  /whiteboards/{whiteboardId}/collaborator
POST   /whiteboards/{whiteboardId}/collaborator
DELETE /whiteboards/{whiteboardId}/collaborator/{collaboratorId}
```